A customer asking whose data use terms govern Claude when it is accessed through Microsoft Foundry will find that Anthropic's terms apply; they are available at https://www.anthropic.com/legal. Anthropic also supplies its safety commitments and its data commitments on this platform. The relationship between the two companies has a specific name here: Anthropic acts as an independent processor for Microsoft.